A finance lead asks that Claude usage be billed through Google Cloud Marketplace, the platform team wants access controlled in Google Cloud IAM, and the engineers want the API that Anthropic itself runs. One offering meets all three requests. Developers reach it through a Google Cloud project and sign in with Google credentials. Its full name is Claude Models on Google Cloud (Anthropic managed), and the parenthetical matters because it separates this service from Google-operated Vertex AI.